# Decision guide: Claude Tag work that needs no connections

Claude Tag is Claude in Slack, reached with an `@Claude` mention. Some of its use cases rely on connections, which are tools an admin links for a channel. The five below work with none, so they suit a channel where nothing has been linked. Find your situation and pick the matching use case.

**You have fallen behind on Slack.** Choose *Catch up*. It is meant for anyone, and Claude summarizes a thread, a channel, or whatever is waiting on you.

**You want help with your own loose ends.** Choose *Work from your own channel*. Claude fields scratch questions, digests channels you don't follow, and chases the things you said you'd do. An issue tracker or GitHub can be added but isn't necessary.

**You staff a channel where requests arrive.** Choose *Triage requests*, intended for support, ops, IT or any intake channel. Claude answers the requests it can, flags duplicates, routes the remainder and rolls up themes. For filing, an issue tracker is an optional extra.

**A discussion has to become something durable.** Choose *Turn threads into docs and tickets*. Anyone can use it to get a decision doc, status memo, ticket, send-ready reply or hosted web page out of a conversation. Drive or an issue tracker is optional.

**You run a project and sign-offs are stuck.** Choose *Track projects and chase approvals*, aimed at PMs, leads and anyone running a project channel. Claude posts standing status digests and follows up on stalled sign-offs, with an issue tracker as an optional connection.

Of the five, *Catch up* is the only one without even an optional connection; the other four can all make use of an issue tracker.